Grading which subagent a router chose first loses its meaning after subagents are folded, which is the weakness of `evals/routing_accuracy.jsonl` in the fictional Tamberwick Home support desk. Measuring whether tasks were completed from end to end is what the answer key of the anthropics/single-agent-loop-kit example wants carried over as the main metric. The eval that does this is `evals/golden.jsonl`, a set of nineteen tasks.